**Reaching a remote MCP server through a proxy**

On a network where outbound traffic goes through a proxy, the MCP Inspector CLI can still connect to remote HTTP/SSE servers, and chosen hosts can bypass the proxy. Both settings come from the environment. The proxy is picked by `HTTPS_PROXY` or `HTTP_PROXY`, whose lowercase forms are also read, and hosts to exempt go in `NO_PROXY`.

```bash
export HTTPS_PROXY=http://proxy.example.com:8080
export NO_PROXY=internal.example.com
mcp-inspector --cli https://api.example.com/mcp --transport http --method tools/list
```